A food-truck locator's developer deployed a fresh S3 bucket, which fails the connection check with "Anthropic could not assume the verify role". It has never passed, and one role is named `anthropic-efs-ingest`.

For customer-owned storage in Enterprise Frontier Safeguards (EFS, in beta), that combination means an earlier setup file was used. Anthropic doesn't accept a new bucket whose roles have fixed names, and changing the roles won't make **Test setup** pass. Instead:

1. Delete the storage destination in the Claude Console.
2. Redo **Connect storage** with a new bucket name, using the dialog's file or values. With Terraform, work in a new folder and don't apply in the earlier one.
3. Afterward, you can remove the earlier roles if no other bucket uses them, and then delete the unused bucket.